A freight company's operations team has an urgent configuration change to make to the link between Claude and its shipment-tracking server. Every Helm run stops on a hash complaint. The engineer has confirmed that the version and hash in his command are right and has contacted the Anthropic account team, but the change can't wait for an answer.

For MCP tunnels in Claude Enterprise, there is an interim way past `chart reference digest mismatch`. He removes the `:<chart-version>` part from the chart address in his Helm command and leaves in place the digest that he verified earlier. He doesn't swap in the registry's digest from the error text, because that value can belong to a replaced chart. This step is meant for an urgent change while the mismatch is being sorted out.